The citation guardrail of `/claim-chart`, a skill in the litigation-legal plugin of Anthropic's claude-for-legal repository, treats each pin cite (column/line, page, deposition page:line, Bates or ¶) as a claim about the cited document that the attorney verifies. Claude is told not to fabricate cites; when one cannot be produced, the cell is marked `needs-evidence` or `gap`. Every verbatim quote must also have its origin recorded in the companion CSV and in the spreadsheet's hidden source column.